`roles/claude.admin` is the role you need to set up a customer-managed key (CMEK) on Claude Models on Google Cloud (Anthropic managed), where it takes the place of Organization Admin. A CMEK is a key you hold in your own key management service for Anthropic to encrypt your data with. Setup starts by opening the Claude Console from the Google Cloud console. No bucket is required to use a key there.